**How do I fetch the newest version of a plugin without knowing its version ID?**

*I have a plugin ID from our Claude Enterprise org. Must I list every version just to get the top one?*

No. The Claude Enterprise Plugins API has a single-version endpoint, `GET /v1/organizations/plugins/{plugin_id}/versions/{version}`. For `{version}` you can pass a version ID or the literal `latest`. The literal resolves to whichever version the plugin's `latest_version_id` identifies when the request arrives. You need an Enterprise Admin API key with the `read:plugins` scope.

In the Python SDK, the version is the first argument and the plugin ID is a keyword:

```python
import anthropic

client = anthropic.Anthropic()

version = client.organization.plugins.versions.retrieve(
    "latest",
    plugin_id="plugin_01Hq3vX8kZcN2mB7pR4tY9wL",
)
print(version.id, version.manifest_version)
```

A version is an immutable snapshot of the plugin's files from one upload.